**`AuthenticationError` is not a JSON problem**

`AuthenticationError`, like `RateLimitError`, is one of the Claude SDKs' typed API errors. A handler written to retry after unparseable tool input from an `eager_input_streaming` tool must rethrow these errors, or an auth or rate-limit failure will be misread as bad JSON. The handler catches the JSON parse error and nothing else (in Python, the `ValueError` from the stream iterator). It also limits how many times it re-issues the request.